**Review checklist: a few days after handing a job to Claude Tag**

When you hand Claude an ongoing job in a Claude Tag channel, schedule the first check for a few days later. These lists cover the choice of job, the setup and the result.

**The job**
- It is something you keep healthy over time, such as a launch, a stream of decisions, or a resource people depend on.
- If it is a launch, Claude is watching the tracker and the channels, working out why items are stuck, finding what is missing, and bringing you the decisions that only you can make.

**The four handover steps**
- The work has a channel, new or existing, where both you and Claude post.
- What Claude needs to read is connected.
- Claude has been told the goal, what it owns, and which decisions to check with you on. This post is the ownership message.
- You are correcting Claude as it goes. Whenever it has surfaced something useful or missed something, you have said so in the thread and saved the pattern.

**Signs that the handover is done**
- The ownership message is posted in the channel.
- Claude has acted on that message once without anyone asking.
- Claude has brought you one decision rather than making it itself.

All three signs are needed. A posted message with no unprompted action from Claude, or action with no decision yet brought to you, means the handover is still in progress.